Outcomes is a feature of Claude Managed Agents, introduced by Anthropic at Code w/ Claude SF 2026, in which developers define a rubric for what a good output looks like. A separate grader evaluates each result in its own context window. The grader sends the agent back to revise until the result meets the bar.